**In the cookbook's review-pr command, Claude checks out the branch before it looks at the diff, correct?**

Correct. The `review-pr` slash command in anthropics/claude-cookbooks makes checkout the first step, using the GitHub CLI (`gh`):

```
gh pr checkout $ARGUMENTS
```

Only after that does it tell Claude to collect context about the pull request, with two commands:

```
gh pr view $ARGUMENTS
gh pr diff $ARGUMENTS
```

In all three commands, `$ARGUMENTS` stands for the PR number or URL that the user passed in. The checkout is Step 1 of the command, and the view and diff calls make up Step 2, which gathers the PR details ahead of the review itself.